An operations engineer, Farid, is paged because the job that downloads bulk Claude output stopped with HTTP status 400. The job logs only the status number, so he cannot tell one 400 from another.

The response body holds more. The Claude API's Retrieve Message Batch results endpoint, `GET /v1/messages/batches/{message_batch_id}/results`, lists three specific error codes, each returned with HTTP status 400: `claude_code_key_creator_not_member`, `cmek_key_disabled` and `organization_on_hold`. The code appears as the value of `error.details.error_code` in the response body. The list is not exhaustive for failures, since any method can also return the general HTTP errors. Farid can extend the log without assuming that a code is present. In plain Python, where `body` is the parsed JSON response body:

```python
details = body.get("error", {}).get("details") or {}
print(details.get("error_code"))
```